**Finding out why a test span was not delivered**

If the Claude API cannot deliver its test span to a telemetry destination, the explanation appears in `error`, inside the `result` of the response. That `result` has the type `failure` rather than `success`, and it comes back in a 200 response. In the beta Test a Telemetry Destination endpoint, the object describing an undelivered span is called `BetaTelemetryDestinationTestFailure`.